Requests carrying a user profile ID yield no Safety Cases for a company offering Enterprise Frontier Safeguards (EFS) on Claude Platform unless it has a suitable bucket. The bucket connected in step 3 of setup therefore needs to be able to take in two kinds of content: Safety Cases, and the readable copies of prompts and responses that are called Transcripts.